An aircraft-maintenance log search tool serves some airlines through Amazon Bedrock and others through Claude Platform on AWS. Since both run on AWS, its developer wrote one go-live checklist for them.

The two platforms differ in who confirms that zero data retention (ZDR) access is on for eligible end customers.

| Platform | Who confirms |
| --- | --- |
| Amazon Bedrock, Microsoft Foundry, Claude Models on Google Cloud (Google managed) | The Anthropic account team |
| The Claude API, Claude Platform on AWS, Claude Models on Google Cloud (Anthropic managed) | The company, by confirming retention settings and sending a test request |

The checklist becomes two. The Bedrock airlines wait for the account team's confirmation. For Claude Platform on AWS, an organization admin confirms the retention settings and the developer sends a test request through the eligible workspace to a model that the terms cover. Eligible traffic moves only afterward.